During a code review at a travel agency, Hamid notices that a colleague's cleanup routine records `id` from the reply after removing an agent setup. The reply also contains a second identifier field, and he wonders whether the two could ever disagree and which one belongs in the log.

The reply is the `BetaEnvironmentDeleteResponse` returned by Delete Environment, a beta endpoint of the Claude API (`DELETE /v1/environments/{environment_id}`). In that object `id` is deprecated, and code should read `environment_id` instead. The two cannot disagree, because `id` always has the same value as `environment_id`:

```json
{
  "id": "env_011CZkZ9X2dpNyB7HsEFoRfW",
  "environment_id": "env_011CZkZ9X2dpNyB7HsEFoRfW",
  "type": "environment_deleted"
}
```

Hamid asks for the routine to switch to `environment_id`. The logged values stay identical, and the code stops depending on a deprecated field.